The ticket for a library's summer reading report was estimated at a full week. Its author assumed that getting a spreadsheet out of Claude meant defining an agent, provisioning an environment and opening a session, although the backend already sends plain Claude Messages API requests.

None of that setup applies. Agent Skills (task-specific instructions and files that Claude loads when relevant) can be used directly on the Messages API, which is a different surface from Managed Agents. The code never calls `client.beta.agents`, `sessions` or `environments`. It pairs the `container` parameter, which lists the skills, with the code execution tool, which runs them. The existing Python call gains two arguments:

```python
response = client.messages.create(
    model="claude-opus-5-6", max_tokens=16000,
    container={"skills": [{"type": "anthropic", "skill_id": "xlsx", "version": "latest"}]},
    tools=[{"type": "code_execution_20260521", "name": "code_execution"}],
    messages=[{"role": "user", "content": "Build a spreadsheet of sign-ups by branch"}],
)
```

Both arguments are needed on each request, and no beta header is involved.